A customized `/synthesize-research` skill in Claude Cowork carries a team's severity scale, its standing feedback sources and its brief format. The skill originally ships with the Product Management plugin, and the tailored version can be shared with teammates. Once shared, every product manager on the team clusters feedback the same way, and roadmap review reads one consistent Voice of Customer page no matter whose area it covers.